The Ory Agent Plugin, Ory's plugin for Claude Code, includes three slash commands: `/local-up`, `/local-down` and `/temporal-up`. They are listed in the Claude plugin marketplace as part of what the plugin contains, together with the Ory Claude MCP server, six skills such as ory-local-dev and ory-auth-setup, and six hooks.